**Q: What does anthropic-sdk-rust expect from a PR's scope and description?**

Its CLAUDE.md asks for one logical change per PR, with a large feature split into stacked PRs. When you replace a PR, close the old one with a link to the new one. Port a behavior change to the other SDKs and link the sibling PRs, or say why it is specific to this language.

The description says what was wrong, with a short before and after, what changed and how you know it works. It lists every new public name, parameter and option. It also calls out behavior changes, wire-level changes, breaks in hand-written API, divergence from the other SDKs and anything you could not verify. Update it when a later commit changes the scope.